**Q: A coworker uses `/simplify` and `/loop` in Claude Code, plus `/color` and `/btw`. I assumed these were custom add-ons she wrote. Where do I download them?**

There is nothing to download, because all four ship with Claude Code. They come in two kinds. `/color` and `/btw` are built-in commands. `/simplify` and `/loop` are bundled skills, meaning skills that are packaged with the Claude Code CLI rather than ones that a user has added. So your coworker didn't write them, and your own install should include them as well. If you want to confirm what your current session offers, run `/help`.